**Q: What do I need in place before I try an `org:admin` login with the `ant` CLI? I installed the tool some months ago.**

Two things: the right role and a current CLI. The `org:admin` scope lets a token manage a Claude Console organization, and a person can sign in with it only while holding the admin role in that organization.

Your older install may not be enough, because this sign-in needs the latest version of the `ant` CLI. Print the version you have:

```bash
ant --version
```

Then look at the newest release listed at https://github.com/anthropics/anthropic-cli/releases and compare the two. If your copy is behind, install the latest version before you attempt the admin sign-in.